Waiting a few minutes and then retrying is the right response to one of the messages you can meet while setting up Claude Code's PR Steward for GitHub pull requests. It appears on the **Claude Ship** admin page when billing setup can't be reached for the moment, and it reads `PR Steward can't be enabled right now: billing setup is temporarily unavailable`.